The `legal-hold` skill, part of the litigation-legal plugin in Anthropic's claude-for-legal repository, does not make scope calls alone. It proposes a scope for the hold from the matter context, and the user confirms it. The skill gives a reason on each side: a scope that is too broad creates operational burden, and one that is too narrow creates spoliation risk. It leaves the balance to the user's judgment.